**Which telemetry destination writes slip past verb wildcards in a deny policy?**

The ones that begin with other verbs. On Claude Platform on AWS, denying `aws-external-anthropic:Create*`, `Update*` or `Delete*` still allows adding workspaces to a destination and removing them, and the test action starts with `Test`. To block every write route under `/v1/organizations/telemetry_destinations`, deny all six actions by name:

```json
{
  "Effect": "Deny",
  "Action": [
    "aws-external-anthropic:CreateAccountTelemetryDestination",
    "aws-external-anthropic:UpdateAccountTelemetryDestination",
    "aws-external-anthropic:DeleteAccountTelemetryDestination",
    "aws-external-anthropic:TestAccountTelemetryDestination",
    "aws-external-anthropic:AddTelemetryDestinationWorkspace",
    "aws-external-anthropic:RemoveTelemetryDestinationWorkspace"
  ],
  "Resource": "*"
}
```

The first three are the actions your wildcards would match. The last three are the ones that those patterns leave open.